# Which SDK languages received what in October 2026

A team that picks a Claude SDK language for a desktop or browser automation project will find that two October 2026 betas covered different sets of languages.

## Toolset classes: Python and TypeScript

On October 7, 2026, Python SDK 1.12.0 and TypeScript SDK 0.132.0 added beta classes for the browser use tool and the computer use tool. The developer subclasses one and writes one method per tool against their own browser or desktop automation. In return, the SDK runs the tool loop, the URL and file policies that the developer sets for the browser, and the developer's approval callback.

## Tracing: seven languages, plus the API

OpenTelemetry export launched in beta on October 14, 2026, for tracing Messages API requests and Claude Managed Agents sessions in an observability platform. The Claude SDK emits spans in Python, TypeScript, C#, Go, Java, PHP, and Ruby. Spans can also come from the API, after an OpenTelemetry destination is added in the Claude Console.

Python and TypeScript are the two languages named in both releases. A Go or Java service appears only in the tracing release.

## A constraint that no language removes

For computer use on Claude Haiku 5.5, launched October 7, 2026, the platform determines the tool version. The Claude API and Google Cloud take the `computer_toolset_20260801` toolset, Amazon Bedrock takes `computer_20251124`, and `computer_20250124` returns a 400 error on that model.